# A short glossary of `ant` CLI credential terms

These entries define words that come up when authenticating `ant`, the Claude Platform command-line tool.

**Interactive sign-in token.** The credential that `ant auth login` issues after a browser flow. One such token covers at most one workspace.

**Named profile.** A stored sign-in with its own name. Since a token can't span workspaces, you create one profile per workspace, for example with `ant auth login --profile other-ws`. The sign-in asks you to choose the workspace in the browser unless you supply `--workspace-id`, which skips the picker.

**Environment credential.** A value in `ANTHROPIC_API_KEY` or `ANTHROPIC_AUTH_TOKEN`. Either one outranks the active profile and any profile that `ANTHROPIC_PROFILE` names. When that happens, `ant` says so in a note on stderr.

**Google Application Default Credentials.** What `ant` authenticates with when it calls Claude Models on Google Cloud (Anthropic managed). That route involves no `ant auth login` and no API key. Its setup runs in order: prepare the credentials, give the project ID and workspace ID, keep competing settings unset, and verify with `ant auth status`.

**Active row.** The line in `ant auth status` output that shows which candidate won. The output has a `Credentials` section and a `Workspace` section, and the winner in each is marked `(active) *`:

```text
Credentials
  (active) * Profile (user_oauth) [via active_config]       sk-ant-oat01-EXA...
...

Workspace
  (active) * Workspace                                      wrkspc_01... (Engineering)
```

**Exit status of `ant auth status`.** Not something for a script to test. The command describes the current state and runs no health check.